Network rules for Claude Code's sandboxed commands can be placed in any of the four settings files, whether user, project, local, or organization-managed. Not every piece is honored everywhere, though: `tlsTerminate`, `allowManagedDomainsOnly`, and `strictAllowlist` have a narrower set of sources. All of these keys sit under `sandbox.network`, the object that decides which hosts, ports, and sockets sandboxed commands can reach.